**Discovering an authorization server's endpoints in MCP**

Once a Model Context Protocol (MCP) client knows which authorization server issues tokens for a protected HTTP server, it has to find out that server's endpoints and capabilities. It sends a GET request for a metadata document describing them. The standard defining this Authorization Server Metadata is RFC 8414. When a client won't start the login flow, check this metadata for two things: a `code_challenge_methods_supported` entry, and an `issuer` that matches the MCP server's Protected Resource Metadata document.